Fast mode's supported model IDs on Claude Platform are `claude-fable-5-2`, `claude-mythos-5-2`, `claude-opus-5-6`, `claude-opus-5-5` and `claude-opus-5`. Their status is not uniform. The feature, which raises output tokens per second at premium pricing, is available for Claude Fable 5.2, Claude Mythos 5.2 and Claude Opus 5.5. Claude Opus 5.6 has it on Claude Models on Google Cloud (Anthropic managed) and Claude Models on Google Cloud (Google managed). For Claude Opus 5, fast mode is in research preview. Some models also need the `fast-mode-2026-02-01` beta header in Messages API requests.